# Troubleshooting: a linked billing link fails or doesn't work

Linked billing (beta) connects a customer's Claude Console organization to your platform's OAuth app so that Anthropic bills the customer directly. Each paying organization is represented by a user profile that you create.

**The person returns to your app with an access denied error.**
Approval is limited to users with the Admin or Billing role in the customer's organization. Give everyone else a way to pass the request to an administrator. A single approval is enough for the whole organization, and the link remains active if the approver later leaves.

**Someone can't link your brand-new app.**
New apps start in testing, when linking is open only to the test users you have listed (10 at most), each with a monthly limit of $50 or less. Before the app is live, you verify its domain and Anthropic reviews it, unless your organization has invoiced billing.

**You can't link your own organization for a trial run.**
An app can't be linked to the Claude Console organization that owns it. Use a second Console organization that is able to link.

**The link is refused for a returning customer.**
Check whether that organization is already linked to your app under another profile, or whether the profile is already linked to a different organization. Neither side can be doubled up. Unlink the existing link, then link again.

**The customer's Console says Linked, yet customer-paid requests get a 403 error.**
One possible cause is a mismatched profile ID. A request that names a profile with no link is refused this way. Use the ID that started the link, and check it carefully, because naming another customer's profile bills that other customer.